Either onboarding a first customer or adopting a single user profile for the entire application leads to Anthropic's first user profile approval, and only after that approval should test requests go out. Production requests have their own checkpoint: confirmation that the bucket change is in effect, since before that point Anthropic-managed storage might receive Sealed Safety Data. Both checkpoints apply to a company starting traffic in its Enterprise Frontier Safeguards (EFS) workspace on Claude Platform.